Continuing a Claude Code conversation from a GitHub Actions run requires its session ID, which the `session_id` output supplies for use with `--resume`. Whether the run ended in 'success' or 'failure' appears in `conclusion`, and the location of the JSON execution log appears in `execution_file`. When `--json-schema` is included in the `claude_args` input, `structured_output` holds the structured fields as a JSON string. These are the four outputs of the Claude Code Base Action, `anthropics/claude-code-base-action`.